A data science lead maintains a text-mining pipeline for medical charts and must decide whether to keep tuning it or change approach. She looks for a company that faced the same choice. Carta Healthcare did, according to Anthropic's April 8, 2026 article about it. Its early systems used natural language processing (NLP) to extract clinical registry data automatically, but pattern recognition could not replicate clinical judgment. "That's where Carta Healthcare started years ago with NLP, and it's exactly why we moved to LLMs," says Hannah Glaser, Applied AI Applications Manager at Carta Healthcare. LLMs are large language models. The company evaluated several models before settling on Claude for its Lighthouse platform. Glaser gives the reason as Carta Healthcare's own finding: "No other model we evaluated showed the same capability for understanding and interpreting clinical documentation."